An accounting software vendor has two agents on the Claude API: one operates a desktop program and the other works in a web portal. The finance lead's cost sheet uses rounded overhead numbers, and he wants real figures now that the team has changed which tools are enabled.

The rounded numbers describe default setups: about 4,500 input tokens for `computer_toolset_20260801` (computer use) and about 6,600 for `browser_toolset_20260801` (browser use). Disabling members with `configs` reduces the count, so those defaults may no longer fit.

Claude Platform offers two better measurements for both toolsets. Before sending a request, the token counting endpoint gives an estimate. After the request, the `usage` object in the response reports the exact count. The team can forecast with the endpoint and record `usage` for the actual numbers.